A plant user may be certain that the timezones they declared for each system are correct even when two timestamps for the same event disagree after conversion to one zone. Since a measurement is evidence and a declaration is only a claim, the disagreement is supposed to be reported as found and never adjusted to fit the user's account. Claude gets this instruction from the `onboarding` skill in the Claude for Manufacturing plugin, where the comparison is called the offset self-check.